# Worked example: a weekly report with Claude Tag

Priya usually works with Claude Code in her terminal. Today she uses Claude Tag, Anthropic's Slack app, in her team's channel.

**Starting.** She tags `@Claude` and asks for a summary of last week's open issues from a service the admin connected to the channel. The query runs with the channel's credentials, just as it would for any teammate.

**Adding a constraint.** While Claude works, she realizes that duplicates should be excluded. At her terminal she would interrupt Claude Code and reprompt. Here she replies in the same thread:

```text
Leave out anything marked as a duplicate.
```

The reply lands as a message, and Claude folds the constraint into the task already running.

**Bringing in her own access.** Priya also wants data from a tool she added as a connector on her claude.ai account. Claude Tag can use a person's claude.ai connectors in a channel under two conditions: the request is that person's own, and that person has allowed it. Priya allows it, which covers her own requests.

**Keeping a preference.** The summary arrives as paragraphs, and the team prefers tables for every report. A reply would fix this one task, but the rule should hold in future threads too, so she stores it in channel memory, the instructions Claude keeps for this channel:

```text
@Claude remember for this channel: reports go out as tables
```

Next week a teammate starts a new thread in the channel, and that session reads the instruction.